**Context in AI-assisted security work: the Uber case**

Context is a recurring subject in the interview with Uber Chief Information Security Officer Philip Martin that Anthropic published on October 13, 2026. It appears both in how Uber reviews its services and in how Uber watches its AI agents.

Martin located the big difference between prior models and the frontier models of that date in their ability to incorporate additional context over long time horizons, which results in very specific outputs. During a security review or threat modeling exercise, Uber can let the models consume a service's code, its design documents, issues in Jira, and historical context on what the service is supposed to do and what it interacts with. The team's own history shows the change. It began threat modeling with Claude before Claude Code existed and compiled context manually. With Claude Fable, Claude was collecting that material on its own from code, design docs and ticket history.

Detection depends on context too. Uber open-sourced a monitoring product called AI Detection and Response (ADR), which Martin described as complementary to Anthropic's safeguards. Uber has its own view of agent activity and also receives output from Anthropic's classifier. Both can be integrated into Uber's overall detection environment, much like a traditional cybersecurity one, so that an agent acting outside its bounds is detected and answered in real time. In Martin's words, "It's all about assembling context effectively to reach a decision as fast, and with as much certainty, as possible."

Uber also studies trends in model behavior, in many cases with LLM assistance. Martin ranked this understanding of emerging patterns as defenders' second priority. Newly discovered behaviors lead to safeguards built into the real-time platform, and the search continues because constraints create new behaviors.